# Customer Support Agent and Financial Data Analyst Compared

Two projects in Anthropic's claude-quickstarts repository are written in TypeScript and run with npm. The Customer Support Agent is an AI-assisted support system with access to a knowledge base, and the Financial Data Analyst analyzes financial data through chat with interactive visualization. The repository's CLAUDE.md development guide describes both.

| Topic | Customer Support Agent | Financial Data Analyst |
|---|---|---|
| Install | `npm install` | `npm install` |
| Dev server | `npm run dev` (full UI) | `npm run dev` |
| Lint | `npm run lint` | `npm run lint` |
| Build | `npm run build` (full UI) | `npm run build` |
| TypeScript | Strict mode, proper interfaces | Strict mode, proper type definitions |
| Components | Function components with React hooks | Function components with type annotations |
| Named library | shadcn/ui for UI components | Recharts for data visualization |

The four basic commands match, but the guide lists layout variants only for the Customer Support Agent. Running `npm run dev:left` gives the left sidebar version, `npm run dev:right` the right sidebar version, and `npm run dev:chat` the chat alone. Its build variants are found in package.json. Formatting in that project follows the ESLint Next.js configuration. For the Financial Data Analyst, the guide adds that state is managed with React hooks.

One repository-wide convention covers both projects along with every other quickstart. An Anthropic SDK client instance is named `client`, in source files and equally in the snippets of READMEs and guides. The TypeScript form is `const client = new Anthropic();`, and the Python form is `client = Anthropic()`.